**The `claude --teleport` branch fetch is non-interactive**

When `claude --teleport` fetches a Claude Code cloud session's branch, the fetch never waits for input in your terminal. It fails if git or ssh would ask for a password, a key passphrase, or confirmation of a new SSH host. The checkout then works only if your local clone already has the branch. For the two SSH cases, load your key into `ssh-agent` and run the fetch once by hand first to record the host:

```bash
git fetch
```